**`system:serviceaccount:*` as a `subject_prefix`**

`system:serviceaccount:*`, used as the `subject_prefix` of a Workload Identity Federation rule for the Claude API, matches every service account in the Kubernetes cluster. The field is compared with a token's `sub` claim, which has the form `system:serviceaccount:<namespace>:<service-account>`, and a trailing `*` makes it a prefix match. With this value, any pod can obtain a federated Anthropic token.

```json
{ "subject_prefix": "system:serviceaccount:*" }
```